Yuki's team added a tool server to their project. It works when she starts Claude Code from the repository root, but when she starts from a subfolder the tools are gone. She has been leaving herself a note to always launch from the root.

Running `/mcp` in Claude Code shows each MCP server's connection status, and a server that fails to start is marked as failed. A frequent cause is a relative file path in the server's `command` or `args`. Such paths resolve against the directory where Claude Code was launched, not against the location of `.mcp.json`.

That matches Yuki's symptom: changing her launch directory changes what the path points to. She should inspect `command` and `args` for relative paths and replace them with paths that don't depend on the launch directory.